`room:master` is the classic Zoom OAuth scope described as "View and manage sub account's Zoom Rooms information". The Zoom plugin's scopes reference in anthropics/knowledge-work-plugins associates it with APIs that add, list and delete Zoom Rooms and that get and update Zoom Room settings and account settings. Its list also includes Use Zoom Room controls, Change Zoom Rooms app version, Config Zoom Room Controller Apps and Get Zoom Rooms virtual controller URL.